`@Claude connect` tells an admin during pairing whether an earlier Claude in Slack install predates a permission that Claude now uses. If it does, a Slack admin clicks the install link in that reply and approves the consent screen, which installs over the existing app. Otherwise the move to Claude Tag needs no app-side action. Existing Claude in Slack settings, namely allowed users and the verified-domain restriction, carry over.